A community theater's ticketing vendor keeps its stack on Google Cloud and is adding a rehearsal-calendar agent on Managed Agents. During testing, the developer copies session output into a notes file to reconstruct what the agent did, and she wants a proper transcript-like view.

OpenTelemetry tracing gives her one. A session emits spans, each a recorded step, and grouping them by `gen_ai.conversation.id` (the session thread ID) and sorting by start time lets her read a thread as a transcript.

The two Google Cloud options differ on this point. Claude Models on Google Cloud (Anthropic managed) lists OpenTelemetry for Managed Agents as well as the Messages API, on all models. Claude Models on Google Cloud (Google managed) lists it for the Messages API alone. For a traceable Managed Agents session, the Anthropic managed option is her choice.